**Q: Am I right that the rulebook template in the Claude Code Migration Kit was modeled on a document from a real migration?**

Yes. The kit's `templates/RULEBOOK.md` says its shape is a generalization of Bun's PORTING.md, the rulebook written for Bun's port from Zig to Rust. PORTING.md runs to 576 lines, and the template cites it as "a filled-in example at production scale," linking to the commit in the oven-sh/bun repository.

The two documents serve different purposes when you write your own rulebook. The template supplies the general shape with bracketed placeholders such as `[source language]` and `[target language]`, while PORTING.md shows what a completed rulebook looked like for one specific production port.